Cue — Beyond Slides, a Claude marketplace plugin for building presentations from notes, describes its workflow in three steps. The user first opens a private preview of the presentation. Revisions are then made in Claude. Finally, the user presents with cue. The plugin's listing puts the sequence in a single line: "Open a private preview, revise it in Claude and present with cue."